The platform engineer at an online tutoring company keeps a wiki page listing everything set up by hand for a homework-feedback agent: where it runs, its credentials, its memory and its schedule. The company already uses Terraform, and he wants to know which pieces can move there.

The Anthropic Terraform provider (`anthropics/anthropic`, in beta) has resource types for Claude Managed Agents. The agent and its environment are `anthropic_beta_agent` and `anthropic_beta_environment`. Vaults and their credentials are `anthropic_beta_vault` and `anthropic_beta_vault_credential`. Memory is covered by `anthropic_beta_memory_store` and `anthropic_beta_memory`. A deployment, which starts sessions on a schedule, is `anthropic_beta_deployment`. Skills use `anthropic_skill`, a name with no `beta` in it.

That list isn't exhaustive. The Terraform Registry shows the remaining types and the data sources, and each resource's page there gives its arguments.